A router that picks skills for a business owner needs to know which ones would only partly succeed with the tools currently connected, and what to offer in their place. Anthropic's Small Business plugin (repository anthropics/knowledge-work-plugins) solves this with a skill-by-skill listing of required connectors, optional connectors and a fallback that needs no connected tool. That listing is the connector map, the file `connector-map.md` inside the smb-router skill.